A podcast producer's shell script tags episodes by topic using Claude. She wants replies in a fixed shape, and she is tired of balancing braces and quotes in a long JSON body.

The `ant` CLI lets her write the whole request in YAML. Structured outputs, the Claude Platform feature that makes a response follow a JSON schema, are set through `output_config.format`, and `ant messages create` reads the body from a heredoc:

```bash
ant messages create <<'YAML'
model: claude-opus-5-6
max_tokens: 1024
messages:
  - role: user
    content: >-
      Tag this episode: an interview with a chef about bread.
output_config:
  format:
    type: json_schema
    schema:
      type: object
      properties:
        topic: {type: string}
        is_interview: {type: boolean}
      required: [topic, is_interview]
      additionalProperties: false
YAML
```

The schema still needs `additionalProperties: false` on each object. Although the request is YAML, Claude's answer is JSON, returned in the response's text content block.